**Decision guide: does the Val Town plugin match your project?**

Three questions help a developer judge whether the Val Town plugin from the Claude marketplace suits a piece of work.

*Where will the project be built and deployed?* The plugin exists for building and deploying on Val Town. If Val Town is the destination, the plugin is aimed at that job.

*Which subjects does the project touch?* Compare your plan with the topics of the platform skills, the Val Town-specific skills included in the plugin. A project with a React front end lines up with React UI. One that keeps data in SQLite or handles email finds each of those on the list by name. Work on a schedule corresponds to cron/intervals, and connecting to outside services corresponds to third-party integrations. OAuth, HTTP vals and templates complete the set of eight topics.

*Do you want the server, the skills or both?* The plugin is a bundle. According to its marketplace listing, it packages the Val Town MCP (Model Context Protocol) server alongside the platform skills, so choosing the plugin brings both parts.

As an example, a developer planning a scheduled job on Val Town that records results in SQLite and reports them by email would find three listed skill topics relevant: cron/intervals, SQLite and email.